The Parameter Strategy phase (Skill 4) in the scientific-problem-selection workflow of Anthropic's Bio-Research plugin has four deliverables. They are a complete parameter inventory, a strategic rationale for the decisions about which parameters are fixed and which float, a flexibility matrix for contingencies, and a project ensemble, which means a family of related projects. The phase closes with this checkpoint: "Have you fixed 1-2 meaningful parameters while maintaining flexibility? If too rigid, adjust."